The backend of a book-club app is only half finished, but its developer wants to kick off the chapter-summarizing agent today, straight from a terminal.

The `ant` CLI can start a Claude Managed Agents session from the shell, on the condition that the agent and an environment already exist. `ant beta:sessions create` takes both IDs, and this example adds a title:

```bash
ant beta:sessions create \
  --agent agent_011CYm1BLqPXpQRk5khsSXrs \
  --environment-id env_01595EKxaaTTGwwY3kyXdtbs \
  --title "Summarization task"
```

The flag names differ in form: `--agent` for the agent and `--environment-id` for the environment. Example output looks like this:

```json
{
  "id": "session_01JZCh78XvmxJjiXVy3oSi7K",
  "status": "running"
  /* ... */
}
```

If he set the resources up with `ant apply`, both IDs are in `claude-lock.json`. The returned session `id` is what he passes to `--session-id` when sending a message.